**I've wired up plenty of vote buttons before. For a Zoom webinar poll in the Meeting Web SDK, I assume I pass the poll ID plus a single answer ID as the second argument?**

The first argument is the poll ID, but the second is an array of objects rather than a single ID. In the Zoom plugin's Meeting SDK webinars reference, each object pairs a `questionId` with an `answerIds` array, and the attendee's call is awaited:

```javascript
const pollingClient = client.getPollingClient();

// Submit poll answer (attendee)
await pollingClient.submitPollAnswer(pollId, [
  { questionId: 'q1', answerIds: ['a1'] }
]);
```

Here `client` is the Web SDK client created with `ZoomMtgEmbedded.createClient()`. Note that `answerIds` is an array even in this example, which holds one answer. The values `'q1'` and `'a1'` are example IDs only.